**After we turned on `disableCommandPluginSources`, one marketplace's `headersHelper` command stopped running in Claude Code. I thought that setting affected only plugin installs.**

Its reach is wider. The managed-only key `disableCommandPluginSources` blocks the `command` plugin source, which installs a plugin by running a marketplace-declared command on the user's machine. When the key blocks command sources, it also blocks a marketplace's `headersHelper` command.

The exception is a marketplace that managed settings declare: its `headersHelper` command isn't blocked by this key. If you need that command to keep working, have your organization declare the marketplace in managed settings.

Two version requirements apply. The setting itself needs Claude Code v2.1.229 or later, and blocking `headersHelper` needs Claude Code v2.1.238 or later.